**I assumed the Zoom plugin's Fast Mode Node Example just sends my API secret straight to Zoom Scribe as the bearer token. Is that how it works?**

No, the bearer value is a signed JSON Web Token (JWT), and the secret serves as the signing key. The Fast Mode Node Example in the Zoom plugin's scribe skill builds the token with `KJUR.jws.JWS.sign` from the `jsrsasign` package, using the HS256 algorithm. In the payload, `iss` holds the value of the `ZOOM_API_KEY` environment variable, and `ZOOM_API_SECRET` is passed as the last argument to sign it:

```js
return KJUR.jws.JWS.sign(
  'HS256',
  JSON.stringify({ alg: 'HS256', typ: 'JWT' }),
  JSON.stringify({ iss: process.env.ZOOM_API_KEY, iat, exp }),
  process.env.ZOOM_API_SECRET,
);
```

Here `iat` and `exp` are the token's issue and expiry times. Both environment variables need values on the server that runs the proxy.